Monitoring the Activity Feed of the Compliance API gives no warning that scheduled task sessions have been removed. The feed skips both relevant events: the user deleting the task, and the resulting deletion of the sessions that the task's runs started. A Claude Enterprise organization watching the feed therefore sees nothing, and the deleted sessions cannot be recovered through the Compliance API.